Whether an agent calls Claude through Microsoft Foundry, Claude Platform on AWS, Amazon Bedrock (bedrock-runtime included) or the Claude API itself, it can display Claude's notes between tool calls, in beta. The same holds for Claude Models on Google Cloud, in both the Anthropic managed and the Google managed form. All of these platforms list the feature, progress updates, at the same beta level, and requests send the `thinking-display-updates-2026-08-18` beta to use its display setting.